API errors follow when a model ID is guessed or assembled by hand, and tacking a date onto a Claude model name is one way to construct such an ID. Seventeen of the 18 current Claude models list no dated full ID, so there is no listed date to copy. Only Claude Haiku 4.5 has one. For the other seventeen, the Claude API request carries the alias exactly as published, for example `claude-haiku-5-5`, `claude-sonnet-5-6` or `claude-opus-5-6`.